`[verify]` and `[verify-pinpoint]` are citation tags in the law-student plugin of Anthropic's claude-for-legal repository. They are attached to citations that come from the model's knowledge or from web search, as opposed to citations retrieved through the CourtListener or Descrybe research connectors. A citation with either tag should be checked against a primary source before anyone relies on it. According to the plugin's README, citations are tiered in this way "so your verification time goes where it matters."